**Design note: how Claude builds custom visuals and what form they take**

**Medium.** Claude's custom visuals, a beta feature on web and desktop in chat and Cowork, are made with HTML, the building blocks of web pages. They are neither photos nor illustrations. Building in HTML makes each visual interactive and tailored to the question, where a static image would be fixed.

**Form follows the request.** Claude might generate different kinds of visual depending on what is asked:

| Request | Possible result |
|---|---|
| "Show me how this process works" | A flowchart |
| A CSV upload with "What does the data show?" | An interactive chart |
| "Help me decide between two different options" | A side-by-side comparison |
| "Visualize this system or concept" | A diagram alongside Claude's explanation |

**Model choice.** Among Claude models, Opus performs the best at visualization tasks. For a complex visual, the recommendation is to pick a more intelligent model.

**Output formats.** A visual appears inline in the response and is not saved automatically. Three options preserve it:

- *Copy as image* produces a static snapshot, suited to notes, slides or a quick paste.
- *Download* saves an .svg or .html file.
- *Save as artifact* converts the visual into an artifact, which can be kept, published and iterated on over time.

A flowchart destined for a presentation fits Copy as image, while a chart that will go through further revisions and be published fits Save as artifact.